**Q: Our campaign links are a mess, because everyone on the team tagged them in their own style. If I use the Google Analytics plugin from Automations.app, it'll go through and rewrite the live links for me, won't it?**

It isn't meant to do that. The relevant skill in the Google Analytics Skills – Automations.app plugin for Claude is `ga4-campaign-tagging-audit`. It audits your existing URLs and drafts a consistent UTM scheme, meaning a convention for campaign tags on links, for acquisition reporting in Google Analytics 4 (GA4). The listing describes its purpose as "attribution hygiene" and says it is not for automatically changing active links. What you get is an audit and a draft scheme.